A hotel booking company stores its organization's data outside the US. One of its developers is sketching a pipeline that grants Claude each new service's repository, so that teams can ask for code changes in Slack.

Granting repositories from a pipeline is normally a job for the Claude Tag API, which is in beta and limited to Claude Enterprise organizations. The pipeline would update a Claude Tag Bundle, which gives Claude GitHub access wherever it is attached in Slack, by sending every current entry plus the new one.

For this company, that step isn't available. Organizations that store data outside the US are among Claude Tag's organizations with restricted changes, and those organizations can't add repositories to a Bundle. The developer should leave the add step out of the design, along with any swap of an `owner/*` wildcard entry for named repositories, which counts as adding.